**Managed MCP servers: the Salesforce entry in the Enterprise Admin Console**

**Managed MCP servers** is where an admin adds the Salesforce MCP server for Claude Desktop. It is on the **Connectors** page under **Desktop 3P**, in claude.ai → **Organization settings**. The admin clicks **Add → Blank**, enters these values and clicks **Save changes**:

| Field | Value |
| - | - |
| Name | `salesforce` |
| Transport | Streamable HTTP |
| URL | `https://api.salesforce.com/platform/mcp/v1/platform/headless` |
| OAuth | Bring your own client |
| Client ID | Consumer Key of the agent registered in Salesforce's Headless Toolkit App |
| Authorization server | `["https://login.salesforce.com"]` |
| Callback host | `localhost` |